**`memory_store_id` in Create a Memory (Amazon Bedrock, beta)**

`memory_store_id` is the path parameter of the Claude API's beta Create a Memory endpoint on Amazon Bedrock. It is a string, and it holds the ID of the memory store in which the new memory will be created. A memory is a text document at a path inside a store. Store IDs have the form `memstore_...`. The value goes into the URL, in place of the braces:

```
POST /anthropic/v1/memory_stores/{memory_store_id}/memories
```